`user.interrupt` and a deployment pause work as a pair when the Claude Managed Agents (beta) agent you are stopping runs on a schedule. The interrupt goes to the running session and stops its model response. The pause prevents the deployment from starting another scheduled run, though manual runs remain allowed. Archiving the deployment is the alternative to pausing, and it ends the schedule permanently. On Claude Models on Google Cloud (Anthropic managed), revoking Google Cloud access accomplishes neither half: the session and the scheduled deployment both continue.